**Two conditions for prefix check coverage**

The prefix check, which verifies that the content before a resent thinking block is unchanged, covers a block when two conditions hold. A model with preserved thinking, such as Claude Sonnet 5.5 or Claude Mythos 5.2, must have produced the block, and the request must go to one of those models. On the Claude API, models outside that group, Claude Opus 5 among them, don't run the check, and the blocks they produced aren't covered by it.